An MCP App view is one rendered instance of the app's UI, and Claude opens a new one for each new tool call. If the new view supports the `fullscreen` display mode, it can replace a view that is already open in the side panel or full screen. A full-screen view can be replaced whichever connector it came from. A view in the side panel, next to the conversation, is replaced only if both views came from the same connector.